**`user.message` as the way to continue interrupted workflow runs**

`user.message` is the event that gets an interrupted workflow run going again in Claude Managed Agents (beta). A run paused by `user.interrupt` ignores budget updates, including when the interrupt arrived while the session sat at its budget (its list-cost ceiling). The update leaves that run paused and emits no `workflow_run.status_running` event for it. Order matters at the cap, where new messages are rejected with a 400 error. Change or remove the budget first, and then send a `user.message` that asks the agent to continue its runs.